To bring locally running Claude Code and Claude Cowork under Anthropic's business associate agreement (BAA), an organization on a HIPAA-ready Claude Enterprise plan starts with a request to its Anthropic account team, so having such a team is a requirement. The Primary Owner acts second, applying what the account team has made available. Anthropic calls the thing being requested and applied the HIPAA configuration.